**How many tokens come with each Claude Enterprise seat?**

*I'm budgeting for our Claude Enterprise rollout, and I figured every seat includes some monthly token quota per person. What's the number?*

There is no per-person number. On the current usage-based Claude Enterprise plan, a seat carries no individual token allowance. The seat fee gives someone access to Claude on web, desktop, and mobile, plus Claude Code and Cowork, and it includes no usage.

Tokens are charged separately. Everything your organization consumes is billed together at API rates, no matter which member used it. For your budget, treat seats and usage as two separate lines, and estimate usage as one organization-wide total instead of a quota multiplied by headcount.